**Timing question: can the agent set its Go environment variables before the preinstalled modules get fetched?**

No. In Claude Managed Agents (beta), Go modules listed in an environment's `packages` field install before the agent can set `GOPRIVATE` or `GONOSUMDB`. With `limited` networking, those are the settings used for modules from hosts outside Anthropic's well-known public list (which includes `github.com`, `golang.org` and `k8s.io`). Keep such modules out of `packages` and install them during the session. For example, add `go.example.com` to `allowed_hosts`, then have the agent run this before it fetches the module:

```bash
go env -w GOPRIVATE=go.example.com
```

Both settings skip verification against `sum.golang.org`, so apply them to trusted hosts only.